**Reusing `/sessions/{session_id}/messages` for follow-ups**

Posting to the same `/sessions/{session_id}/messages` path a second time continues a conversation with the Python Claude Agent SDK research agent from the "Hosting your agent" cookbook. The server resumes the session tied to that ID, so the agent still knows the earlier turns. After a first prompt to `demo-1` asking for three AI agent trends, this request can refer back to the answer:

```bash
curl -N -s -X POST http://localhost:8000/sessions/demo-1/messages \
-H 'Content-Type: application/json' \
-d '{"prompt":"Tell me more about the second one."}'
```